`result.messages` is the value that a Python MCP (Model Context Protocol) client returns from its `get_prompt` method after requesting a prompt from an MCP server. These messages form a conversation, and that conversation can be fed directly into Claude. The arguments that the client supplied are already interpolated into them.

```python
async def get_prompt(self, prompt_name, args: dict[str, str]):
    result = await self.session().get_prompt(prompt_name, args)
    return result.messages
```